The Prior Authorization Review skill is a Claude Code skill in the anthropics/healthcare GitHub repository, built for health insurance payer organizations. It supports custom templates for the notification letters that communicate prior authorization outcomes. During Subskill 2, named Decision & Notification, the skill automatically searches its notification letter templates folder. When it finds a template that matches, it uses that template to generate the letter.